# Timeline of a work item in the OpenShell self-hosted sandbox demo

This sequence follows one Claude Managed Agents session through the NVIDIA OpenShell demo in anthropics/claude-quickstarts. Steps marked "hook" happen only when `ON_WORK_HOOK` names a policy program.

1. **Startup.** `start.sh` confirms that the OpenShell gateway (the local service that creates sandboxes) answers and builds the image. It then execs `ant beta:worker poll --on-work on-work.sh`, taking the environment ID from `claude-lock.json` and the environment key from `.env`.
2. **Claim.** `on-work.sh` runs once for each claimed work item. It keeps the session token from the item's `secret` and discards the other tokens bundled there. An item without a token is refused.
3. **`admit` (hook).** Nothing exists yet. The hook gets the token on stdin, can refuse with a non-zero exit, and can print `key=value` labels that later calls receive in `ON_WORK_LABELS`.
4. **`policy <file>` (hook).** If a new sandbox is needed, the hook writes its policy to `<file>`; a non-zero exit creates none.
5. **`verify <file>` (hook).** This runs right after creation, or before a restart or reuse, on the policy the gateway reports. Exit 0 accepts the sandbox. Exit 1 deletes and replaces it, `/workspace` included, though for a new sandbox it refuses the session. Other codes refuse.
6. **`start` (hook).** A non-zero exit refuses the session just before the worker starts.
7. **Work.** The token is piped to `ant beta:worker run`, which reads it from `--work-secret-file /dev/stdin`.
8. **Stop.** When the worker exits, `on-work.sh` stops the sandbox. Its processes die, while `/workspace` and `/tmp` remain.
9. **Next message.** A new work item restarts the same sandbox with a new token. By the README's testing, creating or restarting took under a second.